A community-radio station's backend has Claude condense reported studio problems into a short brief. Its developer wants that step to show up under a name of its own, and to be closed properly even on the days when the request throws an error.

OpenTelemetry handles this with a custom span, a named and timed record of one operation, wrapped around the Anthropic TypeScript SDK call. Import `trace` from `@opentelemetry/api`, get a tracer, and await the call inside `startActiveSpan`:

```typescript
import { trace } from "@opentelemetry/api";

const tracer = trace.getTracer("my-service");

await tracer.startActiveSpan("summarize_issues", async (span) => {
  try {
    await client.messages.create({
      model: "claude-opus-5-6",
      max_tokens: 1024,
      messages: [{ role: "user", content: "Summarize the studio issues" }],
    });
  } finally {
    span.end();
  }
});
```

Placing `span.end()` in the `finally` block ends the span whether the call succeeds or throws. The SDK's span nests inside this one.